A game studio's DevOps lead, Tomasz, already has a workspace under Terraform's control and now wants the arguments that are still in beta. He needs to switch resource types without losing the existing workspace.

The Anthropic Terraform provider (public beta) offers `anthropic_beta_workspace` for those beta arguments, and it manages the same workspace as `anthropic_workspace`. To move a workspace across, Tomasz adds a `removed` block with `lifecycle { destroy = false }` for the old `anthropic_workspace` address, and an `import` block for the new `anthropic_beta_workspace` address.

On a Terraform version before 1.7, the move is done with commands instead: run `terraform state rm` on the old address, then `terraform import` on the new one. Either route is required, because changing only the type in the `resource` block does not move the workspace.